**A `system` prompt for letter-only answers on `claude-opus-5-6`**

The `system` prompt below gets a multiple-choice letter from `claude-opus-5-6` without a prefill, so `messages` holds the `user` question alone. It directs the reasoning into thinking, which keeps explanation out of the reply. The Python code should still check the returned text.

```python
import anthropic

message = anthropic.Anthropic().messages.create(
    model="claude-opus-5-6",
    max_tokens=1024,
    system="Answer with only the letter of the correct option. Work it out in your thinking first. The reply is plain text with no Markdown and holds nothing but the answer.",
    messages=[
        {"role": "user", "content": "What is Latin for ant? (A) Apoidea, (B) Rhopalocera, (C) Formicidae"}
    ],
)
```